Routings, quote history and standard cost are three kinds of ERP data that the Claude for Manufacturing plugin does not receive from one of its two supported ERP connectors. The skills do not pass over the gap in silence. They state that the data is unavailable and switch to fallbacks, for which the plugin's README points to `shared/erp-connectors.md`. The connector with this limitation is Infor M3.